**Q: Fields per adverse event in Anthropic's clinical-trial-protocol skill?**

Nine items are documented for each adverse event (AE) under subsection 8.3.5 of the clinical-trial-protocol skill (anthropics/healthcare repository):

- AE term: the participant's own words, then translated into medical terminology.
- Start date: when the AE first occurred or was first observed.
- Stop date: when it resolved or stabilized.
- Severity: Grade 1-5 on CTCAE, the Common Terminology Criteria for Adverse Events.
- Seriousness: whether serious adverse event (SAE) criteria are met, yes or no.
- Relationship: Not Related, Unlikely, Possible, Probable or Definite.
- Action taken: intervention held, dose reduced, discontinued, none and so on.
- Outcome: resolved, resolved with sequelae, ongoing or fatal.
- Treatment: medications or interventions given for the AE.